**I tried the Claude Security plugin for a one-off audit and I'm done with it. What's the clean way to remove it?**

Claude Code gives you two ways to uninstall the Claude Security plugin. Inside a Claude Code session, open the `/plugin` menu and uninstall it from there. Outside a session, run this command in your terminal:

```bash
claude plugin uninstall claude-security
```

Either route removes the plugin. Should you need it again, enter `/plugin install claude-security@claude-plugins-official` at the Claude Code prompt to reinstall it from the official Anthropic marketplace.